**How do I get the dark version of the Claude button?**

*New to this! I added the "Sign in with Claude" button and it's white. Is there separate markup for a dark one?*

The markup is the same, with one extra class. Keep `claude-button` on the element and put `claude-button-dark` next to it: `class="claude-button claude-button-dark"`. This works for both buttons in Claude Platform OAuth (beta), sign-in and Linked billing.

The button's CSS reads its fill, hover fill, text and border colors from four CSS variables, and the dark class gives them new values:

```css
.claude-button-dark {
  --claude-button-fill: #141413;
  --claude-button-fill-hover: #262624;
  --claude-button-text: #FAF9F5;
  --claude-button-border: #73726C;
}
```

Layout and sizing still come from `.claude-button`, which is why that class stays on the element.